A data platform lead at a publishing house keeps the company's datasets in buckets under its own cloud account. She would like data from the teams' Claude API traffic to arrive in such a bucket too, and asks whether Anthropic can write there directly.

External Storage, a beta feature of the Claude API, fits this. An External Storage object (`BetaExternalStorage`, whose `type` is `"external_storage"`) represents a storage bucket in the organization's own cloud account. Anthropic writes inference data to that bucket from each Workspace the storage is attached to. If the editorial Workspace and the translation Workspace both have it attached, inference data from both goes to the bucket.

She creates the object with `POST /v1/organizations/external_storage`, sending `efs-2026-10-01` in the `anthropic-beta` header and describing an Amazon S3 or Google Cloud Storage bucket in `provider_config`. It starts as `pending_configuration` and is verified when activated.